Messaging Strengths and Vulnerabilities is an assessment in the competitive-brief skill of Anthropic's marketing plugin (knowledge-work-plugins repository) that applies five criteria to each competitor's messaging. Clarity asks whether a first-time visitor can understand what they do in 5 seconds. Differentiation asks whether their positioning is distinct or generic. Proof checks whether claims are backed by evidence, Consistency checks whether messaging is consistent across channels, and Resonance asks whether it addresses real customer pain points.